**How to work with Linear from Claude Code: four requests**

The Linear plugin, found in the Claude plugin marketplace at claude.com/marketplace/plugins/linear, links Claude Code to Linear's issue tracking platform. Using it means asking Claude, in ordinary language, to interact with your Linear workspace. The plugin's listing offers four prompts to try, and they can be read as the steps of one working session.

1. **See your own work.** Ask which issues are assigned to you:

   "what are my assigned Linear issues?"

2. **Look for related issues.** Search Linear by topic:

   "search Linear for authentication issues"

3. **Record a bug.** When you have a bug in front of you, request a new issue for it:

   "create a Linear issue for this bug"

4. **Change a status.** Name the issue and the status that you want. ABC-123 is a sample issue ID here, and In Progress is the target status:

   "update the status of issue ABC-123 to In Progress"

Steps 1 and 2 read from Linear, while steps 3 and 4 change what it holds. The order above is only one possible sequence, and each prompt stands as a separate request.

These prompts illustrate a wider set of tasks that the plugin supports directly from Claude Code. Besides filing bugs and querying your issue backlog, you can track feature requests and update the statuses of projects.